Noor edits a trade newsletter on shipping. She wants an assistant that answers from her archive of industry reports, shows which report supports each statement, keeps those reports available from one conversation to the next, and can check this week's news.

Three separate features on the Claude Platform match those wishes. Citations ground Claude's responses in source documents, tying answers to her reports. Files lets developers upload documents and reference them across conversations, so the archive remains usable beyond a single chat. Web search and fetch bring current data from the web into Claude, which covers events newer than anything in the archive. All three appear among the capabilities Anthropic lists with the Messages API. Noor's developer would upload the reports with Files, use Citations for grounded answers, and add web search and fetch for current data.